**I assumed that once the claude-for-manufacturing skill builds a model and its checks come back clean, it marks the geometry estimate confirmed by itself. Is that how it works?**

No. Under the geometry estimate contract in Anthropic's claude-for-manufacturing plugin, the skill that builds the estimate always emits `approval.status` as `draft`. The contract's wording is: "The skill emits `draft`, always." It never marks its own model confirmed. Only the estimator moves the status, to `confirmed` or `declined`, and that happens at Gate 3, the review at which the estimator rules on inferred datums and operation assumptions. The contract's worked example shows this with sample data: the document integrity result is `clean`, the `unreadables` list is empty, and the approval status is still `draft`.